Suppose a teammate writes, "Use the most powerful Claude model for this job," and names no model line at all. On the Claude API that description points to Claude Fable 5.2, so the request should carry `claude-fable-5-2`. "Most capable model" lands on the same ID, as do "fable" without a number and "fable 5.2". Its live limits can be confirmed through the Models API, shown here with the Python SDK:

```python
m = client.models.retrieve("claude-fable-5-2")
m.max_input_tokens   # context window
m.max_tokens         # max output tokens
```